Whenever any item fails, a camping-gear shop's script throws away the entire bulk run of 8,000 Claude-written packing tips and starts over. The developer wrote it that way because he assumed one failure tainted the rest.

It doesn't. In the Message Batches API, which handles Messages requests asynchronously, each request is processed independently, and the failure of one request has no effect on the processing of the others. Twelve errors leave the remaining tips untouched.

A better script does two things. It checks the batch's processing status regularly, so it knows when processing has ended. Then it applies retry logic only to the failed requests: it reads each `result` field, picks out entries marked `errored`, looks at the error information they carry, and resubmits those requests by their `custom_id`.